A Claude Enterprise organization that wants to release plugin versions from its own pipeline, decide who may use a plugin, or take stock of the plugins it has can do so through the Plugins API. Callers may drop the `ce-plugins-2026-09-01` header, since the beta ended on December 14, 2026. Doing so makes a valid `anthropic-version` header mandatory on the request.